Days of cover, in the StockPilot weekly-report skill from Anthropic's anthropics/cwc-workshops repository, is the stock on hand divided by average daily sales. The average comes from the last 14 days of `/mnt/user/data/sales_history.csv`. The skill writes the formula this way:

```
on_hand / avg_daily_sales
```